**Three claims about cache reads and context levers, checked against Claude Sonnet 5 data**

The evidence below comes from Anthropic's issue-triage agent on Claude Sonnet 5, run on August 19, 2026, as a 20-issue job and a long variant. "Cache share" means the percentage of prompt tokens read from the prompt cache. Every cost change is relative to the same job with caching and input trimming on and no context lever.

**Claim 1: "A lower cache share means a more expensive run."** The long job contradicts this. With no lever, its cache share was 95%. Adding the prune, which rewrites search results over 2,000 characters, lowered the share to 85%, and the run still cost 39% less.

**Claim 2: "Two levers with the same cache share cost about the same."** They did not. Context editing also landed at 85% over the whole of the long runs, yet it cost 4% more than no lever, while the prune saved 39%. The overall figure also hides variation inside a run: under the prune, the first request after a task boundary read 89% from the cache and the other requests read 81%.

**Claim 3: "Clearing or shortening context always saves something."** The 20-issue job shows two ways this fails. The prune had nothing to rewrite, since no search result exceeded its threshold. Context editing, set to clear at least 2,000 tokens once the prompt passed 20,000, made the run 73% more expensive. Its long-job settings were larger (at least 40,000 tokens once the prompt passed 50,000), and both jobs kept the three most recent tool uses, but neither configuration reduced cost.